**`enduser.sub`**

`enduser.sub` is a telemetry attribute carried by Claude Desktop and Cowork sessions signed in through the Claude apps gateway. Its value is the `sub` claim that your identity provider issues for the user. That claim stays the same when a user's email changes, so it continues to identify the person after an address update. The attribute requires Claude Code v2.1.274 or later on the gateway server.